**What is the Meeting.ai thing I see in the Claude marketplace?**

Meeting.ai is a connector, meaning a link between Claude and an account on another service, and its Claude marketplace listing describes the purpose as "Record, read, and share your meeting notes with Claude." After you connect Claude to your Meeting.ai account, Claude gets access to three kinds of material from that account: your meeting summaries, your transcripts, and your visual notes. From that point you can ask Claude about those meetings in ordinary language, such as requesting a summary of the decisions and action items from your last meeting.